**Should I write my own Playwright driver first?**

*I know Playwright well. I figured step one for a Claude browser agent is wrapping it in a driver. Right?*

It's possible, but it isn't the recommended first step. For the beta browser and computer toolsets in the Anthropic Python and TypeScript SDKs, start with a driver that a provider has published. A driver is the component that operates the browser or desktop, and with a ready-made one an agent takes only a few lines of code. Browser Use, Browserbase, Daytona and E2B publish drivers for these toolsets.

Writing your own is the advanced case, meant for when none of the providers' drivers fits. If you end up there, a browser automation library such as Playwright is what you would build on.